**Q: A Claude Enterprise member's limit was auto-raised and I want to keep the higher number. If I just write the same amount again, that locks it in, right?**

It doesn't. Setting the same amount leaves the automatic raise in place, and Anthropic still reverts the limit some time after the raise's `expires_at`.

What ends the raise is setting the limit to a different amount before the revert, either through the Spend Limits API or in claude.ai. That ends it for good: the `SpendLimit` object's `auto_raise` field becomes `null` and the limit is not reverted, even if a later write sets the raised amount again. The same limit can still get a new raise, though, if a spend-limit increase request in a later period is approved automatically.